A Cowork user who selected "Skip all approvals" can still be prompted before a connector tool runs in a task on their computer. The cause is an organization tool policy of "Restrict to Ask" on that tool, which Claude Desktop v2.16120.0 began enforcing in that mode on 2026-09-29 for newly started tasks only. File tools were affected as well. Where an ask policy used to lead to a refused call, the user is shown a prompt to approve it.